**The `withdrawn` status of an MCP SEP**

`withdrawn` marks a Model Context Protocol (MCP) Specification Enhancement Proposal (SEP) that has been withdrawn at its author's request. Either the author or the sponsor sets this status. The sponsor is the Maintainer or Core Maintainer who acts on behalf of the group sponsoring the SEP. The status is distinct from `rejected`, which means that the Core Maintainers declined the proposal, and from `dormant`, which means that it had no sponsor after 180 days.